**Q: I thought the Preferred browser toggle only mattered on desktop. When I start a Cowork session from my phone, which browser does Claude use, and does my desktop app need to be running?**

The Preferred browser setting in Settings > Cowork also governs Claude Cowork sessions started on web or mobile. It appears when your Team or Enterprise organization enables both browsers. If you prefer the built-in browser, the one inside the Claude Desktop app, the session uses it when that app is open and online. If you prefer Claude in Chrome, the session uses the extension instead. In that case the session must be connected to a desktop, but the desktop app doesn't have to be open.